# Overheard at a whiteboard: an idle timer and Claude's empty thinking events

Two engineers were sketching a relay that forwards Claude Messages API stream events to a mobile app. The model was Claude Sonnet 5.6, with thinking enabled.

**Ines:** My plan resets the idle timer whenever there are characters to forward. Empty strings get dropped early.

**Tomas:** That will cut off healthy streams. Which thinking `display` value are we using?

**Ines:** `"summarized"`. So `thinking_delta` events carry a summary of the thinking, like this one:

```json
{"type": "content_block_delta", "index": 0, "delta": {"type": "thinking_delta", "thinking": "Let me solve this step by step..."}}
```

**Tomas:** The shape is right, but look at the timing. On Claude Sonnet 5.6, and on Claude Opus 5.6 too, summaries don't stream during thinking. A block's summary shows up after its thinking ends, and only if the block gets one.

**Ines:** Then what does the relay see in the meantime?

**Tomas:** `thinking_delta` events whose `thinking` string is empty. Those count as progress. Reset the timer on them and the client won't time out while it waits.

**Ines:** Suppose we switch to `"omitted"` later. I assumed the deltas would disappear.

**Tomas:** They don't. Each `thinking` block still streams one or more `thinking_delta` events, and the string is empty in all of them. No summary text follows.

Ines rewrote the check so that it looks at the delta's type and ignores its length:

```python
def is_thinking_progress(event):
    return (
        event["type"] == "content_block_delta"
        and event["delta"]["type"] == "thinking_delta"
    )
```